Kenji keeps an inventory of his company's AWS resources and needs an identifier for an agent on Amazon Bedrock that will stay valid as the agent is edited. The lookup returns more than one AWS identifier, and he is unsure which one belongs to the agent.

The one he wants is `resource_arn`. In the `anthropic_beta_bedrock_agent` data source, which the Anthropic Terraform provider (public beta) offers for retrieving a Managed Agents agent, `resource_arn` is the ARN, or AWS resource identifier, of the agent itself and not of an IAM role. It never changes. The role's ARN sits elsewhere, in `execution_identity.aws_role.role_arn`.

```hcl
output "agent_arn" {
  value = data.anthropic_beta_bedrock_agent.listed.resource_arn
}
```

One condition affects his inventory: `resource_arn` is null for an agent that was created without one, so some rows may be empty in that column.